When a repository doesn't show up in a self-hosted Claude Managed Agents sandbox, begin with the session's events. A failed clone emits `session.error`, which names the cause for you to fix. With no such event and a sandbox image that you built yourself, the cloning step may not be running. Confirm that, ahead of the worker process that runs tools, your image runs the cloning script `cma-with-repositories`.